`type`, `granted_at` and `role` appear on every collaborator entry returned by List project collaborators in the Claude Compliance API (`GET /v1/compliance/apps/projects/{project_id}/collaborators`). `type` says which kind of principal received the grant. `granted_at` is a timestamp in RFC 3339 format recording when access was granted. `role` is the role granted on the project, and its value is one of `"admin"`, `"editor"`, `"owner"` or `"viewer"`.